An operations analyst wants a dashboard with two screens: an overview of the add-ons in her company's Anthropic organization, and a detail screen that opens when someone clicks a row. The backend is in Go.

Two plugin methods of the Anthropic Go SDK match the two screens. For the overview, `client.Organization.Plugins.List` calls GET /v1/organizations/plugins and returns `*pagination.PageCursor[anthropic.Plugin]`, a page of plugins. For the detail screen, `client.Organization.Plugins.Get` calls GET /v1/organizations/plugins/{plugin_id} and returns one `*anthropic.Plugin`.

```go
page, err := client.Organization.Plugins.List(ctx, anthropic.OrganizationPluginListParams{})

plugin, err := client.Organization.Plugins.Get(ctx, pluginID, anthropic.OrganizationPluginGetParams{})
```

`Get` takes a query argument of type `anthropic.OrganizationPluginGetParams` after the plugin ID, so a call with only the context and the ID won't compile.